**Glossary: beta and data terms for async tools in Claude Managed Agents**

**Async tools.** A beta capability of Claude Managed Agents in which the agent writes short scripts that call its built-in, MCP and custom tools. Anthropic's servers run the scripts, and the conversation continues while a script waits for a result.

**Beta header.** A header that opens experimental features and new model capabilities to you before they join the standard API. Async tools list exactly one required beta header: `managed-agents-2026-04-01`.

**Session.** The unit for which async tools are turned on, at the time you create it. A session is a stateful resource.

**Transcript.** The stored record of a session. A transcript persists until you delete it.

**Zero data retention (ZDR).** One of two data handling statuses given for the feature. Async tools in Claude Managed Agents are not eligible for ZDR, with the one exception described in the next entry.

**Legacy ZDR.** The condition attached to that exception. Self-hosted Managed Agents under Legacy ZDR fall outside the "not eligible" status. The exception names both parts together: the Managed Agents are self-hosted, and they are under Legacy ZDR.

**HIPAA eligibility.** The second data handling status. Async tools are not eligible for HIPAA. The restriction is wider than this one feature, because it covers all Managed Agents sub-features, so a session created without async tools has the same HIPAA status.

**Applicable endpoints.** The API paths that the ZDR and HIPAA statuses cover. There are three: `/v1/agents`, `/v1/sessions` and `/v1/environments`.